Browser use is a Claude Platform tool that connects Claude to a browser run by the developer's own application, where Claude can navigate to webpages, read them, and interact with them. It offers two ways of handling a page. One is structural: the accessibility tree, elements, forms, and tabs. The other is visual: screenshots together with viewport coordinates. Claude has both available through the same tool, so it isn't confined to the picture of a page or to its structure alone.